`ANTHROPIC_AWS_WORKSPACE_ID` is the environment variable that supplies the workspace ID for Claude Platform on AWS in the Anthropic C# SDK. The alternative is to set `WorkspaceId` directly on the client. That client is `AnthropicAwsClient`, which is distributed in the separate `Anthropic.Aws` NuGet package and is available in beta. Amazon Bedrock has its own package, `Anthropic.Bedrock`.